Five minutes after the last request and within 1 hour of last use: the first figure is when a thread expires, and the second is when it is deleted. Both clocks count from the most recent activity on the thread. These limits belong to message threads, the Claude API public beta feature announced by Anthropic on November 2, 2026, which sends only new messages each turn.